`ending_at` marks the end of a report's range in the Usage and Cost Analytics API. For a request that groups by project or project tag (beta header `analytics-usage-cost-2026-08-24`), it's required when `time_bucket_width` is set or when another dimension, such as `model`, is grouped. The name is `endingAt` in Java and PHP and `EndingAt` in C# and Go. Such a request also can't group by `rbac_group_id` or filter with `rbac_group_ids`.